To get call activity from a user's or agent's screen into a CRM, the Zoom plugin's phone skill (in the partner-built folder of Anthropic's knowledge-work-plugins repository) describes a two-step chain for Zoom Phone. First, postMessage events travel from the user or agent UI to an iframe hosted at applications.zoom.us. Second, that iframe supplies an event stream and call controls to the CRM web app, the component responsible for bridging events and keeping UI state. The iframe in the middle of this chain is Zoom's Smart Embed iframe.